On Kubernetes, a self-hosted Claude Managed Agents server keeps its keys in a Secret, and one entry in that Secret has to be present even if it holds nothing. The entry is the place for the key that encrypts the credentials stored in the server's database. Whether you fill it or leave it blank, the Secret must include it under the name `CMA_STORE__CREDENTIALS_ENCRYPTION_KEY`.